# Zoom WebSockets and Zoom webhooks compared

Zoom can deliver event notifications, such as the start of a meeting, to an application by WebSocket or by webhook. The `setup-zoom-websockets` skill in the partner-built Zoom plugin for Claude, kept in Anthropic's knowledge-work-plugins repository, compares the two on six aspects.

| Aspect | WebSockets | Webhooks |
|---|---|---|
| Connection | Persistent, bidirectional | One-time HTTP POST |
| Latency | Lower (no HTTP overhead) | Higher (new connection per event) |
| Security | Direct connection, no exposed endpoint | Requires endpoint validation, IP whitelisting |
| Model | Pull (you connect to Zoom) | Push (Zoom connects to you) |
| State | Stateful (maintains connection) | Stateless (each event independent) |
| Setup | More complex (access token, connection) | Simpler (just endpoint URL) |

The direction of the connection explains the security row. Under the pull model the application reaches out to Zoom, so it has no endpoint to expose. Under the push model Zoom reaches in to the application, and the skill notes that the receiving endpoint needs validation and IP whitelisting.

Latency follows from how long the connection lasts. A WebSocket stays open, and the skill attributes its lower latency to the absence of HTTP overhead. A webhook opens a new connection for every event and treats each event as independent of the others.

Setup effort runs the opposite way. Webhooks need only an endpoint URL, whereas a WebSocket client has to obtain an access token and establish a connection.

The message content is the same on both transports. Events arriving over a Zoom WebSocket have the same JSON format as webhook events: a top-level `event` name, an `event_ts` timestamp, and a `payload` containing `account_id` and an `object`.